**The `key` browser action**

`key`, an action in the Claude Messages API browser toolset, presses a key or a key chord, which is a key combined with modifiers. Two separators define its syntax: "+" joins modifiers to a key, and a space sequences presses one after another. Common key names like "Return", "Tab", "Escape" and "BackSpace" are supported. Its input type is `BrowserKeyInput`.

```
ctrl+a
cmd+shift+p
Backspace Backspace Delete
```

The first two lines are chords, and the third is a sequence of three presses.